**Two ways to check regulatory feeds in Claude for Legal**

To learn right now what has appeared in regulatory feeds since the last check, a user of Anthropic's Claude for Legal runs `/regulatory-legal:reg-feed-watcher`, which is the command for the On-demand Reg Check agent. The Monday-morning digest comes by the other route: a scheduled agent called Reg Feed Watcher polls the feeds and writes it. These two approaches, one immediate and one scheduled, are both part of the `regulatory-legal` plugin.